**Dedicated tools for UX and observability**

Dedicated tools in an agent harness, the software scaffolding around Claude, help with UX when an action has to be presented to a user. Such a tool can be rendered as a modal to display a question clearly, give the user multiple options, or block the agent loop until the user provides feedback. They help with observability too. When an action is a typed tool, the harness gets structured arguments that it can log, trace and replay. Anthropic describes both uses in its article on agent harness design.